A courier app shows riders the assistant's steps as they happen. To design the display, the developer needs a realistic sequence for a question like the weather in San Francisco when Claude must first find the right tool.

An example response from the tool search tool on the Claude API (regex variant, available on Claude 4.5 and later models such as `claude-opus-5-6`) has five content blocks. It opens with text announcing a search. A `server_tool_use` block follows, searching for the pattern `weather`. Third is a `tool_search_tool_result` that references `get_weather`. More text comes next, and last is the call to the discovered tool:

```json
{
  "type": "tool_use",
  "id": "toolu_01XYZ789",
  "name": "get_weather",
  "input": { "location": "San Francisco", "unit": "fahrenheit" }
}
```

The response ends with `stop_reason: "tool_use"`. The app runs `get_weather` and returns its `tool_result`, and it never returns one for the `server_tool_use` block.